An architecture studio wrote its own `sleep` tool so that its assistant could pause during building-energy simulations, once for the TypeScript web app and again for a Ruby admin tool. Async tools on the Claude Messages API replace it. The application answers the simulation call immediately with `status: "running"`, sends the outcome later, and must declare the wait tool, which Claude calls when it has nothing else to do or say until a result arrives.

Both SDKs take the wait tool as a plain object in `tools`.

TypeScript:

```typescript
const tools: Anthropic.ToolUnion[] = [
  { type: "wait_20261101", name: "wait", max_wait_seconds: 600 },
];
```

Ruby:

```ruby
tools = [{type: "wait_20261101", name: "wait", max_wait_seconds: 600}]
```

`max_wait_seconds` is the longest single wait. The API tells Claude this limit but measures no timeout, so the studio's code holds the `wait` call, applies the limit and sends the answer. No beta header is needed.